# Design note: credential headers for a gateway in front of the Claude API

**Context.** Our services reach the Claude API through an internal gateway, a proxy that reads the caller's credential from a request header. The gateway currently reads only `X-Api-Key`. After one service upgraded its Anthropic SDK, its calls began failing with 401 `authentication_error`.

**Cause.** Anthropic SDK releases and `ant` CLI releases that send API version `2026-10-21` by default put the API key in `Authorization: Bearer`. Microsoft Foundry clients are the exception and do not do this. The upgraded service uses such a release and is not a Foundry client, so its key arrives in a header that our gateway never looks at.

**Other causes ruled out.** The Claude API also answers 401 when the `x-api-key` or `Authorization` header is missing, when the key's format is invalid, and when the key has been revoked or deleted. We confirmed that the service's key is well-formed and still active, and that the client does send an `Authorization` header to the gateway.

**Decision.** Change the gateway to read the `Authorization` header. That is the fix for a proxy or gateway that reads only `X-Api-Key`.

**Related rule for OAuth callers.** Some of our scripts make raw HTTP calls with an OAuth token in place of an API key. Those tokens belong in the same header:

```
Authorization: Bearer <token>
```

The gateway must not move an OAuth bearer token into `x-api-key`, because the Claude API returns a 401 for an OAuth token sent that way.

**Retry policy.** The gateway passes a 401 back to the caller without retrying it, as the status is non-retryable.